# Design note: budgets, policies and reporting for teams on a Claude apps gateway

**Goal.** An organization wants each engineering team to share a budget, wants team rules to stack on company-wide rules, and wants to see past spend by team. Teams are represented as identity provider (IdP) groups.

**Limiting spend.** Claude Code 2.1.316 (October 31, 2026) added pooled group budgets to the Claude apps gateway. A pool is one monthly budget shared by a group's members, set with `pooled_budget` on the spend limits admin API. It sits on top of each member's own limit, so the individual limits stay in the design.

**Stacking policies.** The same release added this gateway setting:

```
managed.policy_mode: layered
```

In layered mode every policy that matches a developer applies, not only the first. Each one is merged over those listed below it, so the design lists team policies above the company-wide policy.

**Reading past spend.** Version 2.1.317 (November 3, 2026) added a cost report to the gateway admin API:

```
GET /v1/organizations/analytics/cost
```

It covers a date range and reports spend in total, per developer, per day or per IdP group. The group view relies on a daily record of each developer's IdP groups, added in the same version for gateways with `admin:` set. That record is kept for `admin.identity_retention_days`.

**Telemetry.** For dashboards built on OpenTelemetry (OTel) data, 2.1.317 added four attributes to metrics, events and spans: `anthropic.plan`, `anthropic.seat_type`, `anthropic.provider` and `anthropic.custom_base_url`.